**Can someone show me a complete curl command for registering a customer's AWS KMS key through Claude Platform on AWS? I keep finding only fragments.**

This calls the beta Create External Key endpoint, which creates a CMEK config owned by your organization:

```bash
curl https://aws-external-anthropic.$AWS_REGION.api.aws/v1/organizations/external_keys \
    -H 'Content-Type: application/json' \
    -H 'anthropic-version: 2026-10-21' \
    --aws-sigv4 "aws:amz:$AWS_REGION:aws-external-anthropic" \
    --user "$AWS_ACCESS_KEY_ID:$AWS_SECRET_ACCESS_KEY" \
    -H "x-amz-security-token: $AWS_SESSION_TOKEN" \
    -H "anthropic-workspace-id: $ANTHROPIC_AWS_WORKSPACE_ID" \
    -d '{
          "provider_config": {
            "kms_arn": "arn:aws:kms:us-east-1:111122223333:key/abcd1234-5678-90ab-cdef-000011112222",
            "type": "aws"
          },
          "user_profile_id": "uprof_01SDCCSbTxrXDpWc1phhtcfK"
        }'
```

Replace the ARN and the user profile ID with your own values. A user profile represents one of your customers, so check the ID first: the binding can't be changed later, and the key can only be attached to a Workspace with the same user profile.